**If I make a typo in `gatewayInternalNetworks`, does Claude Code just skip the bad entry?**

*I'm about to push this to our whole fleet for the Claude apps gateway and assumed a mistake would be harmless.*

A mistake blocks sign-in. `gatewayInternalNetworks` is the managed setting that lists the public IPv4 blocks your internal network uses, and Claude Code v2.1.268 or later validates it at `/login` before contacting any gateway. If an entry breaks a rule, such as overlapping another block, or if the value isn't a list of strings, Claude Code refuses new gateway sign-ins on that machine. Try the value on one machine before you deploy it. When the type is wrong, Claude Code also lists the value among the invalid managed settings it reports.